A developer advocate imagines a talk recording in which on-screen elements appear exactly as she speaks the matching words, but she has no idea if that can be built. Anthropic's Thariq Shihipar faced this while making the Claude Fable launch video, which was edited end-to-end using Claude Code. He wanted Claude to create a UI timed with the words he was saying and wasn't sure it was possible. In "A field guide to Claude Fable 5: Finding your unknowns," dated July 6, 2026, he says he asked Claude to create a prototype video using Remotion and a transcription to see if it would work. The step fits his broader view that a prototype is a cheap way to find out what you didn't know before fixing it gets expensive.